Picture a product on AWS that answers customer requests with Claude Opus 5.5, built by a company that wants to offer those customers Enterprise Frontier Safeguards (EFS). Amazon Bedrock (bedrock-runtime) does not fit, because its EFS list for customer traffic stops at Claude Fable 5, Claude Fable 5.1 and Claude Fable 5.2. The company needs the AWS platform whose beta support on the Messages API extends to all models, and the same holds for any model outside the Fable family. That platform is Claude Platform on AWS.